**`tools` in an update: full replacement, policies included**

`tools` in a Claude Managed Agents update replaces the stored list. A custom tool sent without `permission_policy` is silently reset to the default, `always_allow`, so include the policy again each time. To decide whether an update is needed, compare just the fields you set; a read can contain fields and defaults you never sent.

```json
{
  "tools": [
    {
      "type": "custom",
      "name": "get_weather",
      "description": "Fetch current weather for a city.",
      "input_schema": {
        "type": "object",
        "properties": { "city": { "type": "string" } },
        "required": ["city"]
      },
      "permission_policy": { "type": "auto" }
    }
  ]
}
```